Sam found a bug in the code-review plugin he has live in Anthropic's directory. His first idea is to take the plugin down, fix it, and put it back up.

To change what is listed, he should update the published plugin instead of delisting it. Delisting stops updates for people who already installed the plugin and may remove their copy, and bringing it back is a request that can be declined.

Sam merges the fix to the tracked branch, where the directory looks for new versions, and raises `version` if his `plugin.json` sets it. To skip the wait for the scheduled check, he opens the plugin from **Submissions** at claude.ai/directory/manage and selects **Check for new commits**. A version that passes is published according to the plugin's publish setting, and the listing serves the last published version until then.